# How to register a gateway for Claude Tag

A gateway is a service you run between Claude Tag and your internal systems. It verifies the signed identity token on each request from Claude and forwards the request with your own credentials. Registering one takes an organization Owner or an admin with full Claude Tag management permission, and the gateway should already be deployed.

1. In admin settings, open **Federated agent access** under **Claude Tag**. In the **Gateways** section, click **Connect a gateway**.
2. Type the host alone into **Gateway address**, in lowercase, beginning with `https://`, as in `https://gateway.example.com`. Tokens sent to the gateway carry this address as their audience.
3. Select **This gateway checks that each token's subject belongs to your organization**. Until you do, **Run check and connect** is disabled. Tick the box only when the gateway really does reject every subject outside your organization, using an explicit list, the subject prefix, or the `tenant` claim.
4. Keep **Run the check** selected and click **Run check and connect**. Allow up to a minute. A failed check registers nothing.
5. Pick a bundle from the **Access bundle** list, or make one: click **New bundle** if it is shown, fill in **Bundle name**, and click **Create bundle**. Then click **Add to bundle**. The bundle gains a connection whose allowed website is the gateway's host. **Not now** ends registration with no bundle.

If step 4 returns "The check didn't pass", one of three things is wrong. The gateway can't be reached from the internet over HTTPS, its root route doesn't directly answer an empty `POST`, or its subject check is absent or turns away the **Control subject**, the reserved test identity in your organization that Anthropic uses only for this check.